**Q: We're an agency with a full client roster. I gather Adspirer Social Ads can handle more than one brand's ad accounts. Is that accurate?**

It is. The Claude marketplace listing for Adspirer Social Ads, an agent for Meta Ads and TikTok Ads, says it is built for agencies as well as in-house teams. Users can manage multiple brands and client ad accounts from one place, and they can switch between accounts in conversation. Reporting also spans the roster: an agency can run PPC (pay-per-click) and paid media reporting across all of its accounts, which the listing calls "your whole book."